**Working out what Claude Code calls an MCP tool**

Allowing an MCP tool with Claude Code's `--allowedTools` flag, or finding it in streaming JSON output, takes the tool's full Claude Code name instead of the bare one. Suppose a server exposing `roll_dice` was registered this way:

```bash
claude mcp add --transport http quickstart http://localhost:3000/mcp
```

The server part of the name is `quickstart` and the tool part is `roll_dice`, giving `mcp__quickstart__roll_dice`. Other MCP tools are named by the same template, with two underscores at each joint: `mcp__<server>__<tool>`.